Token-by-token generation is how a language model such as Claude produces an answer. It does not write the whole response at once. It predicts one token, appends it to the sequence, and runs the whole computation again to get the next. A 200-token response therefore takes 200 separate passes through the weights, the model's trained parameters. Lydia Hallie's July 7, 2026 article on Claude Code notes that this loop is where most of the user's wait time and output cost come from.